Authentication for Claude in Amazon Bedrock, the Messages API on the `bedrock-mantle` endpoint, can follow three paths. A Bedrock service role is the recommended one. IAM assumed roles are the second option and provide identity-federated access. Bearer tokens are the third, and they are the least preferred of the three. The choice should follow the security requirements of the application.